**Parameters and prompts: controlling reasoning and length in Claude Sonnet 5**

A developer using Claude Sonnet 5 on the Claude API shapes output with request parameters and with prompt wording. Which to reach for first depends on the problem.

*Too little reasoning* is primarily a parameter problem. The effort parameter trades intelligence against token spend, and when complex problems get shallow treatment, including hard workloads at `medium`, the first move is raising it to `high` or `xhigh`. Prompting gives finer control, or serves when latency forces `low`. A suitable line is "This task involves multistep reasoning. Think carefully through the problem before responding."

A fixed thinking budget is not among the options. Manual extended thinking, written `thinking: {type: "enabled", budget_tokens: N}`, went from deprecated on Claude Sonnet 4.6 to removed on Claude Sonnet 5, where it produces a 400 error. Adaptive thinking with effort takes its place.

*Thinking too often* can be handled in the prompt. Large or complex system prompts can lead Claude Sonnet 5 to emit thinking blocks more frequently than desired. Guidance such as "Thinking adds latency and should only be used when it will meaningfully improve answer quality, typically for problems that require multistep reasoning. When in doubt, respond directly." steers this, and its impact on performance should be measured.

*Wordy answers* are also addressed through wording, for instance "Provide concise, focused responses. Skip non-essential context, and keep examples minimal." For a particular pattern like over-explaining, showing the model examples at the right level of concision tends to outperform telling it what not to do.